**My outcome in Managed Agents hit the iteration cap, and then the agent kept working for a bit. Is that a bug?**

That behavior is expected. In Claude Managed Agents (beta), an outcome's grade-and-revise loop is capped by `max_iterations`, which defaults to 3 and allows at most 20. When `span.outcome_evaluation_end` reports a `result` of `max_iterations_reached`, no further grader cycles run. The agent may still run one final revision, and then the session goes `idle`.

Two things follow for your client. Wait for the session to become `idle` before fetching deliverables, since the artifact may change after that event. Also remember that the final revision, if it happens, gets no grader cycle of its own.